**Q: I want in-progress turns to get about two minutes when a Claude Code self-hosted runner restarts. What values do I set?**

Choose the wait first, because the stop timeout has to cover it. Set `--drain-wait-sec` to about the length of the turns and background tasks you want to let finish, so `--drain-wait-sec 120` in your case. The wait ends early if they finish first.

Next, set the stop timeout, the time between `SIGTERM` and the kill, to at least that wait plus 80 seconds at default settings. That gives 200 in place of the recipes' `90`:

```yaml
# Kubernetes
terminationGracePeriodSeconds: 200
```

```yaml
# Docker Compose
stop_grace_period: 200s
```

Self-hosted environments are in public beta on Team and Enterprise plans.